To save tokens, a site-audit crawler shortens old page dumps in its transcript before every new request to Claude Fable 5.1. Partway through large audits, requests begin to fail with an error containing `bound to a different conversation`.

The shortening is an edit to earlier turns, and the fix is to keep the conversation history append-only. Deleting or rewriting something earlier in `messages` invalidates the thinking blocks that came after it. The harness should send each assistant turn back exactly as it was returned, leave earlier entries unchanged, and add new content only at the end. The same rule applies to any harness that edits earlier turns between requests, whether or not the error has appeared. It also covers beta turn-scoped system messages (`clear_at: "next_user_message"`): leave old copies in place, since cleared ones cost no input tokens.